# Full, Compact and By area: the three density modes compared

The floor schematic in the `daily-production-report` skill (Claude for Manufacturing plugin, anthropics/claude-plugins-official) has to stay readable at page width. How much each machine box shows therefore depends on the count of confirmed machines drawn, and the caption states which mode was used. OEE below means overall equipment effectiveness.

| | Full | Compact | By area |
|---|---|---|---|
| Confirmed machines drawn | Up to 24 | 25 to 60 | More than 60 |
| What is shown | Name, OEE, availability, state word | Name, OEE, state word, with availability left to the OEE table below | One schematic per zone, in the drawing's order, each with its own legend line |

By area mode also puts a plant overview ahead of the zone drawings. The overview has one block per zone, coloured by that zone's worst machine, with counts such as "Cell 3: 2 poor, 1 watch, 9 OK". The cutoffs of 24 and 60 are starting values, meant to be tuned against real plants.

## What stays the same however crowded the floor is

- Status is never carried by colour alone, because every machine prints a word or glyph with its state.
- The state words are `OK`, `WATCH`, `POOR`, `DOWN`, `NO DATA`, `OEE N/A` and `UNCONFIRMED`, and none is dropped to make room. The machine name gets abbreviated first, and the full name is in the table.
- Text never goes below the house `--text-xs` size. A name that does not fit is shortened rather than shrunk.
- Machines appear as boxes regardless of their real shape.
- A zone that is not a rectangle is drawn from its outline points if the layout holds them, and as its bounding box if it does not.
- One line says that positions are schematic, not to scale.